A fitness-coaching app sends its Claude traces to a monitoring service. Weeks after setup, a teammate opens the Claude Console hoping to copy the monitoring key from there for another project, and finds that the value is not displayed.

This is how **Request headers** work on a Claude OpenTelemetry destination. The field holds the headers that the Claude API sends with each request to the observability platform, for example the platform's API key header:

```
authorization: Bearer YOUR_OBSERVABILITY_API_KEY
```

After the destination is saved, the Console does not show the header values again, so the teammate has to get the key from wherever the team keeps it. Credentials should go only in header values, not in the endpoint URL or the destination's name. If a listed platform is chosen under **Provider**, the Console asks for its details instead of raw headers.